Yuki pastes team names from a slide deck into a script that creates labels for Claude projects. Most go through, but a few that look perfectly normal are rejected with HTTP 400 and `invalid_tag_value`.

The project tags part of the Claude Admin API, in beta for eligible Claude Enterprise organizations, validates each tag value. To pass, a value must be a string of 1 to 256 characters that meets these rules:

- It has no leading or trailing whitespace.
- It doesn't start with `anthropic:` in any letter case, so `Anthropic:` fails too.
- It contains no control, line-break, invisible or blank-looking characters.

Since her rejected names look fine on screen, Yuki checks them for trailing spaces, line breaks and invisible characters, then resends them to the Add Project Tag Value endpoint. A project's tags additionally take `null`, which removes a key's value from that project.